**Our approvers sometimes take days to respond. Will a deferred tool call in Claude Code expire, and is there a cap on how often we can check back?**

A tool call that a `PreToolUse` hook paused with `permissionDecision: "defer"` in a `claude -p` run has neither a timeout nor a retry limit, so a wait of several days is fine.

The practical boundary is how long the session itself is stored. It remains on disk until the retention sweep controlled by `cleanupPeriodDays` deletes it, which happens after 30 days by default. Plan to collect the answer and resume the session before that sweep removes it.